# Questions and answers: what Claude sees in the RAG answer prompt

These questions concern the prompt that produces final answers in the Claude Cookbook guide "Retrieval augmented generation" (July 2024), a Python walkthrough of retrieval augmented generation (RAG), the technique of supplying Claude with retrieved documents as context.

**How does the prompt keep the question apart from the retrieved text?**
It uses XML tags, and it introduces the documents as material meant to provide context for answering:

```
<query>
{query}
</query>
...
<documents>
{context}
</documents>
```

**What keeps the answer grounded?**
This sentence, placed after the documents: "Please remain faithful to the underlying context, and only deviate from it if you are 100% sure that you know the answer already." It makes the documents the default authority and leaves one exception, for answers that Claude is certain of.

**Does the prompt control how the reply begins?**
Yes. Its closing line tells Claude to answer now and to avoid preamble such as 'Here is the answer'.

**Can one document appear twice inside `<documents>`?**
It can in Level 3, where the function `rerank_results` asks Claude for the indices of the most relevant candidates. In the recorded run (Claude 3 Haiku generating, Claude 3.5 Sonnet judging), one question had only 2 candidates while 3 were requested, and the re-ranker answered "1, 0, 0". The code turned that into `[1, 0, 0]` and left the repeat in place:

```python
reranked_results = [results[idx] for idx in relevant_indices[:k]]
```

The context string gets one block per entry in `reranked_results`, so a repeated index repeats the document's text in the prompt.